A sales enablement trainer is preparing a slide on why the team's assistant looks up who is signed in before doing anything else. He needs a short, accurate summary of what that lookup is for.

The `Me` context guide in the partner-built Common Room plugin, found in Anthropic's knowledge-work-plugins repository, names three uses for the data in `Me`, the Common Room object representing the authenticated user. The first is scoping queries and respecting territory boundaries, which means filtering results to the user's own segments unless they ask for more. The second is personalizing outreach and briefings with the user's name, title and role. The third is inferring context for reasoning, since the user's Persona in Common Room, such as AE, SDR, CSM or Manager, influences how Claude should frame an output.